Claude Dashboards is the former name of Claude Data, the Claude feature that builds dashboards and other formats from questions about a company's data. The rename did not break existing work: dashboards that people made under the Claude Dashboards name keep working. Claude Data is available on Pro, Max, Ultra, Team, and Enterprise plans.